For a month, a market-research firm's agents have been writing reports into their working folders, and analysts collect them whenever convenient. The firm runs self-hosted Claude Managed Agents on Kubernetes and now plans to take internet access away from the pods that run agent commands. Someone assumes that reports from completed jobs are safe.

They are not. Moving an existing install to `egress.mode: closed` permanently deletes the `/workspace` files of every session, and sessions that have already finished are included. The order of work is therefore fixed:

1. Let the sessions that are running finish.
2. Copy out the files that you need.
3. Remove the sandboxes (the per-session pods) of earlier sessions.
4. Run `helm upgrade cma kubernetes/chart --namespace cma -f cma-values.yaml --wait`.

Choosing the mode before any real sessions run avoids the loss.